Accountants, finance teams and Web3 businesses that handle crypto transactions have to categorize them, reconcile them and book them in a ledger. The Claude marketplace lists a connector for that work, offered by the crypto accounting software Breezing. Those three groups are the users that Breezing names for its product, and Xero, QuickBooks Online and Bexio are the accounting platforms to which it books journals.